**Design note: Claude Code and third-party inference providers**

*Scope.* This note records what changes and what stays the same when Claude Code usage goes through a third-party (3P) provider instead of directly through the Claude API (1P).

*The contract stays.* A customer's existing commercial agreement applies to Claude Code usage on the Claude API, on Amazon Bedrock, and on Google Cloud's Agent Platform, unless the customer and Anthropic have mutually agreed otherwise. Anthropic's standard terms govern Claude Code on any platform through which it is accessed.

*Building on Claude.* Developers whose products or services interact with Claude's capabilities, including through the Agent SDK, should authenticate with an API key. A supported cloud provider is one accepted route and Claude Console is the other. Anthropic sales answers questions about which methods a use case permits.

*Internal credentials.* A company can manage its own provider credentials or API keys for its own authorized users, for example in a development environment, a secrets manager, or a machine image. The usage must be billed to the key owner under its agreement with the provider or with Anthropic, and it must not be resold or intermediated.

*Hosting Claude Code for others.* Unless agreed otherwise with Anthropic, each end user of a product that hosts Claude Code supplies a credential of their own. It can be for Amazon Bedrock, Google Cloud's Agent Platform, or Microsoft Foundry, or it can be an Anthropic API key or Claude subscription plan credentials. Billing goes directly to that end user.

*BAA coverage.* Under the HIPAA configuration, a Business Associate Agreement (BAA) with Anthropic does not cover Claude Code routed through a third-party cloud provider or a gateway, nor Claude Code in the Claude mobile app. Anthropic's HIPAA Implementation Guide lists all Eligible Services.